Writing a slash command for Claude Code raises several questions: how the file is laid out, which YAML frontmatter fields exist, how to pass arguments, how to pull in files or run bash, and how to namespace commands. Plugin authors have further concerns, including `${CLAUDE_PLUGIN_ROOT}`, working alongside agents, skills and hooks, validating input and handling errors. All of these subjects belong to a single skill called command-development. It ships in plugin-dev, a seven-skill toolkit found in the GitHub repository anthropics/claude-plugins-official.